Why did no subagents start even though the mode was switched on? In Claude's Python orchestration mode example, which runs `claude-opus-5-6`, a simple or chatty message is expected to get a direct reply with no Workflow tool call. Fan-out to parallel subagents is reserved for substantive work such as reviewing a repository. You do not have to turn the mode off to get this result. The model stays solo on such requests because of the mode reminder, the mid-conversation system message that announces the mode.